An automated test for a gym's membership assistant keeps failing. The terms go to `claude-opus-5-6` through the Claude Messages API as one `search_result` block (your own content with a source and title, citations enabled) holding three text blocks: joining fees, cancellation, guest passes. The test expects a citation of the cancellation passage to start at 2 and end at 2.

Both expected values rest on the wrong convention. In a `search_result_location` citation, block positions count from 0, and the end index is exclusive: it points just past the last cited block. Cancellation is the second block, so citing it alone gives:

```json
{
  "type": "search_result_location",
  "cited_text": "Cancellation: Give 30 days' notice in the app.",
  "source": "https://example.com/terms",
  "title": "Membership Terms",
  "search_result_index": 0,
  "start_block_index": 1,
  "end_block_index": 2
}
```

`cited_text` contains only that second block. Since `end_block_index` is always greater than `start_block_index`, a test that expects equal values can never pass.